**Which events a Messages API stream handler deals with**

Code that consumes a streamed reply from Claude's `POST /v1/messages` endpoint branches on an event's `type` field. There is a start, a delta and a stop event for the message: `message_start`, `message_delta` and `message_stop`. The same trio exists for content blocks, named `content_block_start`, `content_block_delta` and `content_block_stop`. Together these six event types form the union that the Claude Messages API calls `RawMessageStreamEvent`.